An advertising specialist at a regional plumbing company has to propose a search ad budget by Friday. For each phrase on his list he needs to know how many people search for it, what a click costs, how hard it is to compete for and what the searcher wants. He also needs new phrases to consider.

These match the five things that Markifact's Keyword Research MCP pulls, according to the Claude marketplace listing for the Keyword Research by Markifact plugin: search volume, CPC (cost per click), difficulty, intent and keyword ideas. The MCP is the part of the plugin that fetches the data so that keywords can be researched in Claude. The listing names five places the data can come from: Google Ads Keyword Planner, Microsoft Ads, Semrush, Ahrefs or DataForSEO.